List fields inside `match` are replaced whole when a Claude Tag domain entry, a Bundle rule that allows or blocks Claude's requests to hosts, is updated. Nothing is appended. An allow entry that has `GET`, `HEAD`, and `OPTIONS` therefore gains `POST` only safely when all four are sent. The Claude Tag API is in beta for Claude Enterprise organizations only. In the Python SDK:

```python
client = anthropic.Anthropic()

domain = client.beta.organization.claude_tag.bundles.domains.update(
    "apr_01Tk7mWb4XcQ9dF2yLs8Vn3e",
    bundle_id="capp_011CZkZjLP1cWxj5EtMmdgbq",
    match={"methods": ["GET", "HEAD", "OPTIONS", "POST"]},
)

print(domain.match.methods)
```